**Pattern: CRUD Operations (plugin-dev, mcp-integration)**

The CRUD (create, read, update, delete) pattern in the tool-usage guide of the mcp-integration skill, part of Anthropic's plugin-dev toolkit for Claude Code, pre-allows four Model Context Protocol (MCP) tools in a command's `allowed-tools` frontmatter. Each operation then gets its own heading in the command body, and deletion asks for confirmation first.

```markdown
---
allowed-tools: [
  "mcp__plugin_api_server__create_item",
  "mcp__plugin_api_server__read_item",
  "mcp__plugin_api_server__update_item",
  "mcp__plugin_api_server__delete_item"
]
---
```